A newsroom's fact-checking agent, built on Claude Managed Agents (beta header `managed-agents-2026-04-01`), suddenly finds nothing from one of the five outlets in its `web_search` entry's `allowed_domains`. Nobody edited the agent.

The place to look is the Capabilities page of the Claude Console. The organization's web search settings there apply to `web_search` inside sessions, together with the agent's own per-tool lists. When the organization restricts search domains, a result reaches the agent only if both sides permit it. An outlet named in the agent's list but excluded by the organization drops out of the results.

A broader failure has a related explanation. If an administrator disables web search, each `web_search` call hands the agent an error result. The session itself keeps running, so the developer sees failed search calls rather than an ended session. Changing the agent's list does not override either organization setting.